Patching security issues as they are found, upgrading dependencies when needed, handling customer bugs on arrival and automatically fixing items in an issue tracker are all jobs that people were handing to AI agents. Michael Truell, co-founder of the AI coding platform Cursor, listed them for Anthropic as cases of what he called using coding agents programmatically, as opposed to only working with them interactively.